OpusClip's shared GitHub repo of Claude Code skills doubles as onboarding for its revenue team, according to Anthropic's case study. New team members clone the repo on day one and immediately have access to every workflow the team has built, including these slash commands:

```
/renewal-analysis
/morning-brief
/call-coaching
```

Each skill includes its own instructions, so it teaches the process as it runs.